Keeping a PIN or an API key out of the chat window during a browser task became possible with a change that Anthropic listed in the Claude changelog on Dec 18, 2026. When a web page needs one of these values while Claude is working in a browser, the user enters it in a secure form instead of pasting it into the conversation. The entry is filed under the product Claude.